**I was just made a tenant admin for our agency's Claude for Government deployment. What is the Organizations page for?**

The Organizations page in Claude for Government is built for your role: tenant administrators who create and oversee the organizations inside their agency's deployment. An organization is a workspace with its own users, seats, spend caps and product settings.

From this page you can do four things. You can see every organization in your tenant, open any organization's admin view, add a new organization and prepare it for people to use, and copy the email addresses of users across the tenant or within a single organization. Assigning users to organizations happens elsewhere, through routing rules on the Identity and access page.